`ANTHROPIC_BASE_URL` is the environment variable that sets the base URL for `AnthropicClient`, the Claude API client of the Anthropic C# SDK. In code, the same setting is the `BaseUrl` property. When neither supplies an address, the client falls back to its default, `"https://api.anthropic.com"`, so a program calling the Claude API at that address needs no base URL configuration.